Half the answers in a test batch for a Claude-powered tabletop game rules referee read differently from the rest, and the developer suspects that some requests were handled by a model other than the one requested.

An eval runner built with `/claude-api build-eval` should check this on every call. It compares the response's `model` with the requested model and fails the attempt loudly when they differ. The one permitted difference is documented alias-to-snapshot resolution, where a model alias resolves to its specific snapshot. A mismatch is logged in the `errors.jsonl` sidecar, because a provider fallback or capacity reroute invalidates the comparison being made.

The assertion has a blind spot: a silent fallback may not appear in any response field. Where the provider exposes usage or billing records, the developer should also cross-check the run's aggregate usage against them.